**A minimal MCP tool in Python**

Adding two numbers is enough to show every part of a tool definition in version 1 of the MCP Python SDK (`"mcp[cli]<2"`): a server, a decorator, described parameters and a function body. No JSON schema appears in the code.

```python
from mcp.server.fastmcp import FastMCP
from pydantic import Field

mcp = FastMCP("DocumentMCP", log_level="ERROR")

@mcp.tool(name="add_ints", description="Add two integers together")
def tool_fn(a=Field(description="First number to add"), b=Field(description="Second number to add")) -> int:
    return a + b
```

The Python function is called `tool_fn`, while the tool itself is named `add_ints` in the decorator.